**Reaching Claude on Amazon Bedrock in the native Anthropic API shape**

A Claude Code user on AWS who wants requests served in the native Anthropic API shape, instead of the shape of the Amazon Bedrock Invoke API, is looking for the Bedrock endpoint called Mantle. Switching to it does not require a separate set of credentials. Whatever AWS credentials and `awsAuthRefresh` setting already work for Claude Code on Amazon Bedrock also apply to Mantle, although the IAM identity needs Mantle's separate `bedrock-mantle:` actions.